**Writing an architecture memo on running Claude via AWS. Who operates what, in one paragraph?**

There are two offerings, and both let you keep the account and billing you already have. Amazon Bedrock is operated by AWS and sits inside the AWS security boundary. Claude Platform on AWS is operated by Anthropic and is billed through AWS Marketplace. For the memo, the dividing line is the operator: AWS in the first case, Anthropic in the second. Watch the naming too, because "Claude Platform on AWS" has AWS in its title even though Anthropic is the company that runs it.